An engineer at a furniture retailer maintains a stock-checking chatbot built on Claude. His code review notes list four chores scattered across the codebase: dispatching to the right function, sending follow-up requests, keeping the message history straight, and checking argument types.

Those four chores match what the tool runner does. The tool runner is a beta feature of the Claude SDKs that automates tool use, where a tool is a function Claude can ask the application to execute. Once his tools are defined with the SDK helpers and passed to the runner, it automatically:

- executes a tool whenever Claude calls it
- takes care of the request/response cycle
- keeps track of the conversation state
- supplies type safety and validation

His inventory lookup logic stays in his own functions, while the surrounding bookkeeping moves into the SDK.